**How to start isolated Claude Code sessions with `--worktree`**

These steps give each Claude Code session its own git worktree, meaning a separate working directory and branch for the same repository.

1. **Trust the directory first.** If you have never trusted this directory, run plain `claude` there once and accept the trust dialog. An interactive `--worktree` session in an untrusted directory makes Claude Code exit with an error. A `claude -p --worktree` run doesn't need this step, unless you add `--restricted` to it.

2. **Ignore the worktree folder.** Put this line in `.gitignore` so that the contents of worktrees don't show up as untracked files in your main checkout:

```
.claude/worktrees/
```

3. **Launch the first session.** Give `--worktree`, or `-w`, a name:

```bash
claude --worktree feature-auth
```

By default Claude Code creates `.claude/worktrees/feature-auth/` under the repository root, checks out a new branch named `worktree-feature-auth` there, and starts Claude in it.

4. **Prepare the environment.** The new directory is a fresh checkout. Either ask Claude to install dependencies or run your project's setup yourself inside the worktree directory. For gitignored files such as `.env`, add a `.worktreeinclude` file, which carries them into every new worktree automatically.

5. **Launch another session.** Open a second terminal and repeat the command with a different name:

```bash
claude -w fix-login
```

Naming is optional. Running `claude --worktree` with no name makes Claude generate one, for example `bright-running-fox`. Each additional worktree is also a fresh checkout, so step 4 applies to it too.